**Restricting a group to a chosen set of plugin marketplaces**

To keep a group of Claude Desktop 3P users to only the plugin marketplaces in its own permission policy, an administrator switches off the link to the organization-wide list in the Enterprise Admin Console. Doing this with an empty policy list fills that list with copies of the organization-wide marketplaces, and the unwanted ones must then be deleted by hand. The switch is the **Also include the organization’s marketplaces** checkbox, left cleared.